**Asking for more care across a whole conversation**

A knitting app resizes patterns for different yarns and measurements, and nearly every message involves several dependent steps. The developer has already chosen an effort level, the main control over how readily Claude thinks, yet replies still come too hastily. Her workaround is pasting a reminder into each user message.

With adaptive thinking on the Claude API, Claude decides per request whether to think and how long, and the prompt can nudge that decision. A line in the system prompt applies to every turn, so a single line replaces all the pasted reminders. To ask for more thinking, she adds:

```text
This task involves multistep reasoning. Think carefully before responding.
```

She keeps `thinking={"type": "adaptive"}` in the request, and her code continues to handle responses that arrive without a thinking block.